The opening in the board-minutes skill's standard structure records four things. The skill is part of the corporate-legal plugin in Anthropic's claude-for-legal repository. Its opening states who called the meeting to order and at what time, whether proper notice was given or waived, quorum in the form "N of M directors present," and the secretary's name. A waiver of notice is attached as an exhibit if applicable. Attendees come next, grouped as directors present, directors absent, and "also present," which covers management, outside counsel and guests with their roles.